An engineering consultant's technical approach runs eleven pages against a ten-page cap, while a colleague wants to stretch a short part of the same proposal to look thorough. The drafting reference of the grant-rfp-writer skill in Anthropic's Small Business plugin advises against both. It says to respect the page limit exactly, because over-length responses get truncated or rejected. The limit is a constraint on what to include, and deciding what to cut is part of the work, so the consultant trims to ten pages.

It also says not to pad. Evaluators read many proposals in a sitting, and a tight response that answers the criteria is more pleasant to score. In the reference's words, "pleasantness at hour six of scoring is worth real points." The colleague keeps the short part short once it answers its criteria.